**Questions an engineering manager asks about the Claude Code Analytics API**

*Our team already looks at the Analytics dashboard in the Claude Console. Why use an API?*
The Console's Analytics dashboard is the basic view of Claude Code usage. The Claude Code Analytics Admin API returns more detail than that dashboard does, and it avoids the complexity of the OpenTelemetry integration. It also gives programmatic access, so your own code can fetch the numbers and feed a custom dashboard.

*What exactly comes back?*
The endpoint `/v1/organizations/usage_report/claude_code` returns usage metrics for your organization's Claude Code users, aggregated by day. They fall into three groups:

- Productivity: sessions, lines of code added and removed, commits, and pull requests created using Claude Code.
- Tool usage: acceptance and rejection rates for the Edit, MultiEdit, Write and NotebookEdit tools.
- Cost: token usage and estimated costs, broken down by Claude model.

*Can I use it to argue for a wider rollout?*
Yes. Supplying metrics that justify and expand Claude Code adoption inside a company is one of the API's intended uses. Exporting the data into executive dashboards and reports for management teams is another.

*Are the cost figures exact?*
They are estimates. Label them as estimated costs in anything you show to leadership.

*Our developers are claude.ai users in a Claude Enterprise organization. Is this still the right API?*
No. For Claude Enterprise organizations, the Claude Code activity of claude.ai users is reported by a different interface, the Claude Enterprise Analytics API. That API takes an Analytics API key, whereas the Claude Code Analytics API takes Admin API credentials such as an Admin API key.